**Worked example: a morning of questions with InfiniteWatch MCP**

InfiniteWatch MCP is a Claude connector meant for authorized sales, customer support, QA (quality assurance), CX (customer experience) and operations teams. Its users type natural-language questions and stay in Claude throughout. Consider an authorized operations lead who has added the connector and wants to understand recent customer contacts.

Her first question is broad: "What are the top issues in our customer interactions?" She follows with "Show me examples that support that," and then "How has this issue trended, and how does it compare across channels?" Next she asks whether any operational risks stand out and how agents have performed. She closes by requesting a summary of one particular interaction and some how-to guidance relevant to her work.

Each request matches a use that the connector's marketplace listing describes: uncovering top issues, finding supporting examples, analyzing trends, comparing channels, identifying operational risks, evaluating agent performance, summarizing customer interactions and accessing relevant how-to guidance.

Behind those questions sit the eight tools that InfiniteWatch MCP provides:

```
analyze_trend
ask_how_to
ask_infinitewatch
compare_channels
diagnose_issue
get_examples
get_insights
summarize_interaction
```

Several tool names echo the wording of the listed uses. The names `analyze_trend`, `compare_channels`, `get_examples`, `ask_how_to` and `summarize_interaction` recall trends, channels, examples, how-to guidance and summaries, while `ask_infinitewatch`, `diagnose_issue` and `get_insights` complete the set.